**What goes in `version` when pinning an Agent Skill?**

*I pin Anthropic's Skills with a date. Same format for the custom Skills I upload to the Claude API?*

No, the format follows the Skill's origin. Anthropic Skills have date-based versions, such as `20251013`. Custom Skills have version IDs instead, such as `skver_01AbCdEfGhIjKlMnOpQrStUv`. The value `latest` works for either kind. In the Messages API, `version` is an optional field of each entry in the `skills` list of `container`. A custom Skill pinned to one version is written like this:

```python
{
    "type": "custom",
    "skill_id": "skill_01AbCdEfGhIjKlMnOpQrStUv",
    "version": "skver_01AbCdEfGhIjKlMnOpQrStUv",
}
```